**Budgeting tokens after an upgrade from Claude Opus 4.6 or older**

Numbers tuned on Claude Opus 4.6, 4.5 or 4.1 can be too tight on Claude Opus 5.6. A document that measured 10,000 tokens before could measure up to roughly 13,500. Leave more room in cost estimates, in compaction triggers and in `max_tokens` (`maxTokens` for Java and PHP, `MaxTokens` for C# and Go), and validate any local estimator against token counting. The cause is the Claude Opus 5.6 tokenizer, which can use up to about 35 percent more tokens for the same text.